**Deciding whether the API port needs its own setting**

While turning on the egress gateway for self-hosted Claude Managed Agents sandboxes on Kubernetes, two questions settle the port configuration. First, does Amazon VPC CNI enforce network policy in the cluster? If it does, the port value remains `443`. Second, on any other cluster, which port does `kubectl get endpoints kubernetes -n default` report for the API endpoint? Anything besides 443 must be written into `cma-values.yaml`, under the key `egress.gateway.apiServerPort`.